The README of `owner-liveness-sweep`, an action in the anthropics/claude-plugins-community repository, explains why the sweep compares GitHub account ids. According to it, account ids are stable for the life of an account. It follows that an owner login resolving to a different account id than the one recorded in the baseline was released and then re-registered. The sweep reports this case as `identity_changed`.